Suppose you use the SDK or the CLI to create, edit, or remove an OpenTelemetry destination on the Claude API, and the call fails. The tool may be authenticating with a different credential than you intended: an API key is sent instead of your sign-in or token. The fix is to make sure that `ANTHROPIC_API_KEY` isn't set when you make the request.